**`agent.id` and `agent.version` in a Python model update**

`agent.id` and `agent.version` come from the agent that you retrieve before changing its model in Claude Managed Agents (beta). The Python SDK's update call takes the ID as its first argument and the current version as `version`. A third argument, `model`, is an object that holds the new model's `id` and settings such as `effort` (the effort level) and `inference_geo` (where inference runs). Below, `agent` is the retrieved agent and `client` is the SDK client. Change or remove the two settings to match your choices.

```python
updated_agent = client.beta.agents.update(
    agent.id,
    version=agent.version,
    model={"id": "claude-opus-5-6", "effort": "medium", "inference_geo": "us"},
)
```